**Q: Can I add the Lifesight connector to Claude and try it out without being a Lifesight customer?**

No, there are two prerequisites. To use the Lifesight connector for Claude, you need an existing account with Lifesight, the marketing measurement platform, and you need access to a populated workspace. An account by itself does not meet the requirement. Once both conditions are satisfied, the insights that Claude can give you still vary: they depend on your models, your experiments and the data sources you have connected. What you can learn about geo experiments, for example, rests on the experiments in your own workspace.